Union classes in the Anthropic Java SDK, such as `ContentBlockParam`, depart from the builder pattern that most Claude API request and response classes follow. A union has no builder, and it also lacks `toBuilder()`, the method that elsewhere converts an instance back to a builder for copying. An instance of a union comes from one of the static methods on the class, and `ContentBlockParam.ofText()` is an example of such a method.